**How do I get a list of all the Workspaces in my Anthropic organization through the API?**

Call the List Workspaces endpoint of the Claude API, which is `GET /v1/organizations/workspaces`. It returns your organization's Workspaces as a paginated list, so one response holds one page rather than necessarily the whole set. The Workspace objects arrive in the `data` array, and `has_more` tells you whether further results remain.

```bash
curl https://api.anthropic.com/v1/organizations/workspaces \
    -H 'anthropic-version: 2026-10-21' \
    -H "Authorization: Bearer $ANTHROPIC_API_KEY"
```

A bare call like this one returns up to 20 Workspaces and skips both archived Workspaces and the organization's default Workspace. To include those, set the query parameters `include_archived` and `include_default` to true.